**Q: Crossbeam plugin for Claude: how many tools, and which ones start with "find"?**

The Crossbeam plugin in the Claude marketplace lists 16 tools in total. Five of them begin with "find":

```
find_new_accounts
find_overlapping_accounts_and_leads
find_overlapping_partners
find_partner_recommendations
find_partner_shared_contacts
```

The remaining eleven are eight tools that start with "get", such as `get_account_context`, plus `invite_wishlist_companies`, `open_wishlist_invite_picker` and `search_crossbeam_knowledge`. The plugin connects a Claude workspace to Crossbeam's partner and account data, and two of the "find" tools carry overlaps in their names, which matches the listing's description of surfacing overlaps directly in chat.